**Should I keep my "always verify at the end" rule when moving to Claude Opus 5?**

*I've always assumed that telling the model to verify can only help. Our harness even runs a separate verification step after each task.*

On Claude Opus 5 that assumption costs you tokens. The model checks its own work without being asked, so extra instructions produce over-verification, meaning more checking than the task needs. Delete prompt lines such as "include a final verification step for any non-trivial task" and "use a subagent to verify." Do the same for legacy scaffolding in your harness (the code that runs the agent) that bolts on separate verification steps. Taking these out of a Claude Opus 5 setup cuts wasted tokens, and quality does not drop.